Enterprise Frontier Safeguards approval is something a Claude Platform vendor's own company needs from Anthropic in order to let its customers ("end customers") apply for zero data retention (ZDR) on Covered Models. The vendor doesn't have to set Enterprise Frontier Safeguards up. It can also accept the Platform Zero Data Retention terms before the approval arrives. A company that isn't approved applies for Enterprise Frontier Safeguards.